Self-checking is prompted by adding a closing line that tells Claude to test its answer before it stops:

```text
Before you finish, verify your answer against [test criteria].
```

With the bracketed part replaced by real criteria, the line catches errors reliably on current Claude models (Claude 4.6 and later, and Claude Haiku 4.5), most of all in coding and math. Claude Opus 5 is the exception, and such lines should be deleted for it. That model verifies well unprompted, and the instruction can trigger over-verification, which costs additional tokens and latency.